A team can keep an agent's skills in the same GitHub repo as its code and have Claude Managed Agents (beta) load them just by mounting that repo, provided the session runs in a cloud sandbox. The platform looks for skills a single time per session, in whatever state was checked out when the session started, so skills committed afterwards are not discovered in that session. The location it reads is `.claude/skills` in the root of the repository attached as a `github_repository` resource.